**Would switching to bedrock-runtime get us Anthropic SDK spans for Managed Agents?**

*We're on Amazon Bedrock today. A colleague believes the bedrock-runtime variant is the one with agent tracing.*

That switch would not change the listed coverage. Amazon Bedrock and Amazon Bedrock (bedrock-runtime) have the same entry for OpenTelemetry tracing in the Anthropic SDK: the Messages API, available with all models, and nothing for Managed Agents.

Your colleague may be thinking of the third AWS offering. Claude Platform on AWS lists both the Messages API and Managed Agents, again with all models. There the SDK traces the Managed Agents requests your code sends, such as events sent to a session, and the Python, TypeScript, and Go SDKs also trace each tool their session tool runner runs.